A bookkeeper looking at a drawing of a swap wants to spot the fee paid to the blockchain without confusing it with the tokens traded. In the diagram made by the tres-tx-story skill of the TRES Finance plugin for Claude Code, that fee has its own gas arrow, which is always vertical and points down from the bottom of the left wallet circle at x=90.

The arrow starts 2px below the circle edge and is 55px long, with `node_centre_y` being the circle's vertical centre:

```
y1 = node_centre_y + 46 + 2
y2 = y1 + 55
x=98, y=(y1+y2)/2, text-anchor="start"
```

The last line positions the label to the right of the arrow. Beneath the arrow tip, the skill adds a small pill reading "network fee", centred at x=90. A label such as `"0.033 ETH gas"` is 13 characters, which the skill says always fits.